A shift supervisor at a stamping shop hears four theories about a burr problem: bad steel, the night crew, a worn tool and last week's press repair. He wants to know which patterns the data actually shows.

The root-cause-capa skill in the Claude for Manufacturing plugin runs four pattern checks, all computed in code:

- **SPC drift**, where SPC means statistical process control, tested against computed control limits and run rules.
- **Clustering** by lot, shift, operator, machine and tool change, each reported against its base rate.
- **Correlation with a maintenance event**, which runs only once time alignment has been verified.
- **Recurrence**, carried forward from the search made when the nonconformance report was created.

Clustering covers the steel, crew and tool theories, and the maintenance correlation covers the repair. Checks that came back clean are reported separately from checks that could not run.